**Is a TTL required on cache markers, and how is it spelled?**

*I'm new to prompt caching on the Claude API. In C#, must every `CacheControlEphemeral` say how long the entry lives? And would I pass a number of seconds?*

The lifetime setting is optional: `new CacheControlEphemeral()` with nothing else is valid. When you want to state a lifetime, set the `Ttl` (time to live) property using one of the Claude C# SDK's named values, `Ttl.Ttl1h` for one hour or `Ttl.Ttl5m` for five minutes, so there are no seconds to compute. Here is a system block marked for an hour:

```csharp
System = new List<TextBlockParam> {
    new() {
        Text = longSystemPrompt,
        CacheControl = new CacheControlEphemeral { Ttl = Ttl.Ttl1h },
    },
},
```

Swap in `Ttl.Ttl5m` for the shorter lifetime.